**How often to run `/clean_gone`**

`/clean_gone` is the cleanup command of Anthropic's Commit Commands Plugin. It finds local branches marked as [gone] (deleted from the remote repository), removes any worktrees associated with them, deletes the branches and reports what was removed. The plugin's README recommends running it weekly to maintain a clean branch list.

```bash
/clean_gone
```

The README also calls the command especially useful after multiple pull requests have been merged.